`agent_id` and `session_id` are the two grouping fields in the Usage and Cost Analytics API that apply when you want to break down Claude Managed Agents (beta) session usage. Grouping by `agent_id` shows usage for each agent, and grouping by `session_id` shows it for each individual session. They give programmatic access to these breakdowns, without opening the Claude Console.